**Beta is enabled globally in our client, yet one endpoint never switches models. Why only that one?**

Inspect the body that this endpoint sends. On the Claude API, enabling the `server-side-fallback-2026-07-01` beta has no effect by itself, and a request without the `fallbacks` field won't fall back. The field covers a single request, so that endpoint needs its own copy:

```json
"fallbacks": "default"
```

It also doesn't carry over to model calls made by your tools.

If the field is present, confirm what actually happened, because server-side fallback starts only on a refusal from a safety classifier. Even then the refusal can stand: its category may be excluded or have no recommended model, the routed model may be one you can't access, or the requested model may have no fallback models at all.